Standalone Claude Console organizations, defined as having no parent organization, cannot create a Compliance Access Key. That key type is the only one able to carry the scopes required by the Compliance API's content endpoints, such as chats and files. Those endpoints are therefore not available to a standalone organization. A Console Admin API key is no substitute, because it receives a 403 from content endpoints.